One Anthropic organization holds the workspaces for a news publisher's headline tester, its archive search and an experimental sandbox. The developer behind the headline tester is creating an AWS key and would like it tied to that product's workspace alone, leaving the other two out.

Customer-managed encryption keys (CMEK) with AWS KMS allow this. The standard key policy scopes Anthropic's encrypt and decrypt access to the whole organization through this condition:

```json
"StringEquals": {
  "kms:EncryptionContext:anthropic:org_uuid": ["<ORGANIZATION_UUID>"]
}
```

To narrow it further, the key can be limited to specific Claude workspaces by listing their compartment IDs. The developer would list only the headline tester's compartment ID. The organization condition stays in place alongside that limit, since verification of the key fails without it.